A tracked financial email ends up with one general label and one category label in the Finance Email Tracker example from the email-agent demo's UI State and Components Specification (anthropics/claude-agent-sdk-demos). After the state is stored, the listener applies `Finance` and `Finance/<category>` through `context.addLabel(email.messageId, ...)`, then reports `executed: true` and the `actions` entries `labeled:Finance` and `labeled:Finance/<category>`. Failures do not escape as exceptions, because the TypeScript handler catches them and describes them in its `ListenerResult`:

```typescript
try {
  // classify, save state, add labels, return executed: true
} catch (error) {
  return {
    executed: false,
    reason: `Error: ${(error as Error).message}`
  };
}
```